**When a host app's model choice beats managed settings**

Claude Code embedded in another app may use that app's model configuration in place of what the organization's managed settings specify. The managed values that give way are model-selection variables in an `env` block, for example `ANTHROPIC_MODEL` or the `ANTHROPIC_DEFAULT_*_MODEL` family, and four keys: `modelOverrides`, `modelPicker`, `fallbackModel` and `model`. The managed `availableModels` allowlist is different and keeps applying, except when the app provides a list itself. All of this depends on the embedding app setting `CLAUDE_CODE_PROVIDER_MANAGED_BY_HOST`.